**Q: Claude just asked for the tool call a second ago, so I figured my next request only needs to contain the result. Is that enough?**

The result alone is not enough. In the Claude API, the follow-up request must include the complete conversation history plus the new tool result. For a single tool call, the history contains three messages in order: the original user message, the assistant message with the tool use block (Claude's request to run the tool), and the user message with the tool result block (your report of the output).

With a question like "What's the current time?", you send that question, then Claude's request for the time tool, then your result such as `"15:04:22"`, all together in the `messages` parameter.